After an administrator at an insurance software firm deployed Claude Code managed settings to a few laptops, to keep those developers' Claude Desktop on third-party (3P) sessions, the developers reported that the settings from the company's Enterprise Admin Console no longer took effect in Claude Code.

The deployed settings held `cleanupPeriodDays` set to `36500` but lacked one key. These developers sign in to the Enterprise Admin Console from Claude Code, and in that case the managed settings on their devices must also set `forceLoginOrgUUID` to the organization's ID. Without it, Claude Code ignores the console settings on those devices.

The administrator adds `forceLoginOrgUUID` with the organization's ID to the same managed settings. For future rollouts, it is deployed together with `cleanupPeriodDays`, along with `parentSettingsBehavior` set to `"merge"` on any device that has no Claude Code managed settings yet.